**Q: PagerDuty sends my MCP server every incident, but each subscriber only wants certain severities. How do I fan these out?**

Use broadcast emit, from the non-normative SDK guidance in SEP-3415, the MCP Events Extension (created 2026-10-05). You call `server.emit()` without naming a subscription, as in the Python example:

```python
async def on_pagerduty_webhook(payload):
    server.emit(Event(
        name="incident.created",
        data={"incidentId": payload["id"], "severity": payload["severity"], ...}
    ))
```

The SDK fans the event out per active subscription for `incident.created`, calling two hooks that you write. `match` runs first and decides whether the subscription receives the event, here by filtering on `severity`. `transform` runs next and shapes the payload, for example by redacting fields per subscriber. The pattern fits any upstream that delivers all events regardless of subscription arguments.